**Tracking gaps, duplicates and invalid payloads in MCP events**

To see how many events, gaps, errors, reconnects, duplicates and invalid payloads an MCP Events subscription has had, read its card in the MCP Inspector web client, which also states mode, state and cursor and offers **Stop**, **Resume**, **Remove** and **Filter Log**. For the sequence itself, a newest-first log mixes payloads, displayed as inert JSON and badged by payload-schema validation, with markers for gaps, errors, reconnects and termination. These are the **Subscriptions** and **Occurrences** areas of the Events tab, present on modern-era connections to servers that declare the Events extension.